A teaching assistant in economics wanted to know whether she could use her university Claude account to draft practice problems, and she looked only at Anthropic's website for the answer. Claude for Education, Anthropic's commercial product for universities, has another layer she had not checked. A university may have its own internal policies on how Claude for Education is used, and users should refer to their university's policies for guidance. Not every university necessarily has such a policy, so her first task is to find out whether hers does and read it. If she cannot locate one or has questions about her Claude for Education plan account, Anthropic encourages her to contact her university's administrator or administrators.